A path such as `/oauth2/token` is allowed when an admin registers an authorization server's address with Claude Tag, so `https://auth.example.com/oauth2/token` is accepted as written. Four other URL parts are ruled out: ports, queries, fragments and sign-in details. These rules apply to the value in the **Token endpoint** field of the **Connect an authorization server** dialog, found on the **Federated agent access** page under **Claude Tag** in the admin settings sidebar.